**Can someone walk me through this `Inject` line, argument by argument?**

*I inherited C# code that calls the Claude API without the Anthropic SDK, and it runs this before sending:*

```csharp
new TraceContextPropagator().Inject(
    new PropagationContext(Activity.Current?.Context ?? default, Baggage.Current),
    request,
    (carrier, key, value) => carrier.Headers.Add(key, value));
```

That statement writes OpenTelemetry trace context into the request headers so that Claude API spans connect to your application's trace. It is the approach for raw HTTP or any non-Anthropic client.

The first argument is what gets propagated. It pairs the context of the current `Activity` (the active span) with `Baggage.Current`. The `?.` and `?? default` cover the case where no activity is current, and then `default` is passed as the context.

The second argument, `request`, is the outgoing request. The third is a callback that adds each key and value to that request's `Headers`.